During a pull-request review at an airline crew-scheduling vendor, someone spots a role called `anthropic-efs-ingest` in a CloudFormation template just downloaded from the Claude Console. The author wants to deploy it and see what happens.

The template came from the **Connect storage** dialog, which provides the setup file for connecting an Amazon S3 bucket as customer-owned storage in Enterprise Frontier Safeguards (beta). `anthropic-efs-ingest` is a fixed role name, unlike names that start with `anthropic-efs-<RoleDigest>-`. Anthropic doesn't accept a new bucket whose roles have fixed names, and a bucket with such roles can't receive Transcripts and Safety Cases.

The reviewer is right to block the merge. When the dialog hands over a file containing fixed role names, whether CloudFormation or Terraform, leave it unrun and contact your Anthropic account team.